Questions about President Trump's popularity across the whole country, in an individual state, or on various issues such as immigration, health care and the economy fall within the stated scope of one plugin in the Claude marketplace. Its listing says information is available on each of these, drawn from The Economist's Trump tracker. That plugin is The Economist - Graphs.